Wen built a small dashboard of which connected tools each analyst has switched on in Claude. It overwrites a person's whole tool list with the latest change record, and now tools keep vanishing from the chart.

The overwrite is the mistake. His data comes from `mcp_tools_enabled` entries in `claude_user_settings_updated` activities, returned by the Compliance API endpoint `GET /v1/compliance/activities`. When the activity has `organization_id` set, the `previous_value` and `current_value` maps of booleans may list only the tools that changed. They may also be null or absent, because the MCP tools setting covers all of the user's organizations and some changes are therefore recorded without values. With a null `organization_id`, both are always null.

Wen should treat each entry as evidence of a change rather than a full snapshot. A tool missing from the map hasn't necessarily been turned off.